Session tool runner is the name for the TypeScript SDK helper `client.beta.sessions.events.toolRunner`, which executes allowed custom tools in Claude Managed Agents (beta). Its scope is narrow. It sends no `user.tool_confirmation` events, which are the answers to paused tool calls, and it does not expose what the agent writes. An application therefore keeps its own streaming loop active at the same time as the runner. That loop sends the `user.message` that starts the turn, displays the agent's output and replies whenever a call is paused for a decision.